**The `query` field of HubSpot CRM search**

`query` is an optional field of `POST /crm/v3/objects/{type}/search`, and it searches a default set of properties for each HubSpot object type. The hubspot-api skill reference in Anthropic's claude-tag-plugins repository gives those sets for four types. Contacts have nine default searchable properties, companies have four, and deals and tickets have five each.

```
contacts:  firstname, lastname, email, phone, hs_additional_emails, fax,
           mobilephone, company, hs_marketable_until_renewal
companies: name, domain, website, phone
deals:     dealname, pipeline, dealstage, description, dealtype
tickets:   subject, content, hs_pipeline_stage, hs_ticket_category, hs_ticket_id
```